`cacheControl` appears at two levels in the Anthropic PHP SDK. As a key on a block, it marks that particular block for Claude API prompt caching. As a top-level named argument, `cacheControl:` on `$client->messages->create(...)` automatically puts the cache marker on the last cacheable block of the request. The block-level form, which the top-level argument saves writing by hand, looks like this:

```php
['type' => 'text', 'text' => $longSystemPrompt, 'cacheControl' => ['type' => 'ephemeral']]
```